A nightly browser test in Tomás's web shop repository fails at random, and his lockfile should never be edited by hand. He also wants engineers to answer their human reviewers personally. PR Steward, the agent that pushes fixes to GitHub pull requests, can take all of this as house rules in `.claude/skills/steward/SKILL.md`, merged to the default branch. The file can open with frontmatter and continue with plain bullets:

```markdown
---
name: steward
description: House rules for PR Steward in this repository
user-invocable: false
disable-model-invocation: true
---

- Work on failing checks, merge conflicts, and Important findings from Code Review.
- Leave comments from human reviewers to the author.
- Regenerate `package-lock.json` with `npm install`. Don't edit it directly.
- The `e2e-nightly` check is flaky. Re-run it once before you look for a cause.
```

The first two bullets say which work PR Steward takes on. The last two cover one file and one flaky check.